**The server URL of a deployed, protected MCP server**

The server URL of an OAuth-protected Model Context Protocol (MCP) server has two jobs. It is the `resource` value in the Protected Resource Metadata (PRM) document, and it is the audience expected in tokens. When deploying beyond localhost, set it to the exact `https` URL clients connect to. TypeScript servers have one trap: `new URL()` appends a trailing slash to a URL with no path, and the token's `aud` then has to contain that slash.